Sometimes what a product competes against is doing nothing at all, or a manual process. That situation is called "non-consumption", and it is grouped with alternatives that meet the same user need by a different approach, such as spreadsheets set against a dedicated project management tool. The competitive-brief skill in the product-management plugin from anthropics/knowledge-work-plugins labels this whole group indirect competitors.